The result of `prompts/list`, the Model Context Protocol (MCP) request that returns a server's available prompt templates, MAY vary according to the authorization presented on the request in specification version 2026-07-28. A server can, for example, return only the prompts that the caller's granted scopes permit. This is compatible with the rule that the set MUST NOT vary per connection, because credentials are per-request input and not connection state.